# Letter to a new teammate: getting Claude spans from our TypeScript and PHP apps

Hi Marek,

You asked how our two apps will report their Claude calls through OpenTelemetry. Keep one idea in mind before touching any dependency: the Anthropic SDK only creates the spans, meaning the records of its requests and tool uses, and it does so within our own application. Getting them to the observability platform is the job of the OpenTelemetry exporter that our application runs.

Neither app uses the OpenTelemetry SDK yet, so each needs two installs: the latest Anthropic SDK, and the OpenTelemetry SDK with a console exporter, which prints spans so you can look at them.

The TypeScript chat service comes first. The `@latest` tag makes the first command work as either an install or an upgrade, and the second brings in four OpenTelemetry packages:

```bash
npm install @anthropic-ai/sdk@latest
npm install @opentelemetry/api @opentelemetry/sdk-trace @opentelemetry/context-async-hooks @opentelemetry/core
```

The PHP admin panel uses Composer. Notice that the first line names two packages, because `guzzlehttp/guzzle:^7` is installed together with the SDK:

```bash
composer require "anthropic-ai/sdk" "guzzlehttp/guzzle:^7"
composer require open-telemetry/sdk
```

Watch the spelling when you switch between the two. On npm the SDK is `@anthropic-ai/sdk` and the OpenTelemetry scope is `@opentelemetry`; in Composer the names are `anthropic-ai/sdk` and `open-telemetry/sdk`, the latter with a hyphen.

If you later pick up one of our apps that already uses the OpenTelemetry SDK, run just the first command for its language.

Best,
Dana